**What the wizard creates in an AWS account**

Before approving a change ticket, a cloud platform lead at a logistics company asks a plain question: what will this setup add to our AWS account?

When the Claude Office add-in is set to call AWS Bedrock directly, the setup wizard of Anthropic's claude-for-msft-365-install plugin makes three `aws iam` calls:

| Call | What it creates |
|---|---|
| `aws iam create-open-id-connect-provider` | An OIDC identity provider for the issuer `login.microsoftonline.com/<TENANT_ID>/v2.0` |
| `aws iam create-role` | A role named `ClaudeBedrockAccess` |
| `aws iam put-role-policy` | A policy named `BedrockInvoke` on that role |

`<TENANT_ID>` is the organization's Azure tenant ID. The three pieces fit together in order. The provider registers the tenant's Microsoft sign-in as an issuer, the role's trust policy names that provider, and the policy gives the role permission to invoke models on Bedrock. The wizard then prints the role's ARN, which is captured as `aws_role_arn`.